Tomás maintains an internal dashboard that talks to services through a hand-written HTTP client. A colleague fetched a Claude project's labels with Anthropic's `ant` command-line tool without setting anything special, and Tomás wonders what his own client must add to make the same call.

Both are using Get Project Tags in the Claude Admin API (`GET /v1/organizations/apps/projects/{claude_project_id}/tags`), which is in beta for eligible Claude Enterprise organizations. Every request to it has to carry this beta header:

```
anthropic-beta: ce-project-tags-2026-10-09
```

His colleague never typed it because the `ant` CLI adds it automatically, and Anthropic's SDKs do the same. Tomás's client builds raw requests, so he must set the header himself on each call; without it the endpoint answers `404`.